At 10pm a support lead posts in the team's incident channel that checkout errors are climbing and an urgent fix is needed. Anthropic's AI-native SDLC playbook describes how Claude Tag handles messages like this. Claude Tag, available in Slack as of August 21, 2026, makes Claude a member of such channels under its own identity, so each new incident gets a first responder.

The conversation stays in the channel. Anyone there can guide the response, test hypotheses and investigate in real time, and the channel history adds to auditability. Through access to MCP, which exposes tools to the agent, Claude verifies that the metric is back at baseline and confirms it in the thread. It then writes the post-mortem to a version-controlled lessons file that future investigations can read, so the response becomes memory for later incidents.